**Q: I'm trying to match a slide deck to the look of the tear sheets our team generates with the S&P Global plugin. Where do the colors and the font come from, and what are the exact values?**

The component code in the plugin's tear-sheet skill (anthropics/financial-services on GitHub) sets them in two constants. The font is Arial, and seven hex colors, written without a leading #, live in a `COLORS` object that covers the primary and accent colors, the table header fill, alternating rows, borders, header text and footer text:

```javascript
const COLORS = {
  PRIMARY: "1F3864",
  ACCENT: "2E75B6",
  TABLE_HEADER_FILL: "D6E4F0",
  TABLE_ALT_ROW: "F2F2F2",
  TABLE_BORDER: "CCCCCC",
  HEADER_TEXT: "FFFFFF",
  FOOTER_TEXT: "666666",
};

const FONT = "Arial";
```